**`kubectl patch crd --subresource=status`**

This command, run once per cluster for four custom resource definitions (CRDs), records `v1beta1` as the only stored version. It is step 5 of the self-hosted Claude Managed Agents move on GKE, and later GKE versions refuse new sandboxes without it.

```bash
kubectl patch crd sandboxes.agents.x-k8s.io --subresource=status \
  --type=merge -p '{"status":{"storedVersions":["v1beta1"]}}'
```

Repeat it for `sandboxclaims`, `sandboxtemplates` and `sandboxwarmpools`, each followed by `.extensions.agents.x-k8s.io`. Warning: complete step 4, which stores every object as `v1beta1`, first. Kubernetes won't verify that, and a missed object can be neither read nor deleted after `v1alpha1` is gone.